**App-written tool pairs stay, and new versions get new `id` values**

An application-written `tool_use`/`tool_result` pair, which carries a file's text to Claude as an `assistant` message followed by a `user` message, remains in the Claude API conversation once sent. On models with preserved thinking, altering an earlier message can invalidate the thinking after it, so leave both messages alone. Each new version of the file gets another pair appended, with an `id` different from the earlier one, such as the first pair's `toolu_app_agents_md_1`. The new `tool_result` uses that new value as its `tool_use_id`.